**Q: I figured the tool runner would throw if a turn got cut short by a pause. I'm on an `@anthropic-ai/sdk` release older than 0.121.0, so my try/catch covers it, right?**

It doesn't, because no error is raised. On TypeScript releases before `@anthropic-ai/sdk` 0.121.0, and on Python releases before `anthropic` 1.1.0, the beta tool runner ends when a Claude API response has `stop_reason: "pause_turn"` and hands that paused turn back as the final message. The pause means the server-side tool loop reached its iteration limit, so what you receive is an unfinished turn. On those versions, handle `pause_turn` in a manual loop: append the response unchanged as an assistant message, send the request again, and cap the resumes. From 0.121.0 and 1.1.0 on, the runners resume by themselves.